# Questions from a Claude Desktop on 3P gateway pilot

*Which credential gets a pilot running fastest?* For a proof of concept of Claude Desktop on third-party (3P) with a self-hosted LLM gateway, a static API key fits, as it does where the gateway already issues per-team keys. Generate it in the gateway; no device preparation is needed. It is a long-lived secret that travels in the managed profile under `inferenceGatewayApiKey`.

*Is Test connection enough?* It sends a test request to the gateway, but it is not a real session. For that, click **Apply Changes** and **Save & Restart**, then send a message in both the Claude tab and the Code tab. Auto mode checks need testing too.

*Our gateway requires a client certificate (mutual TLS). What does each test prove?* **Test connection** checks the certificate in the operating system's store. Replies in the two tabs check the PEM files that Claude Code reads. No certificate is presented until the gateway's address has been applied, and an already configured app must be quit and reopened.

*Where do the file paths go?* Put both absolute paths in `env` of Claude Code managed settings, where they apply to all users of the device. On macOS the file is `/Library/Application Support/ClaudeCode/managed-settings.json`:

```json
{
  "env": {
    "CLAUDE_CODE_CLIENT_CERT": "/path/to/client-cert.pem",
    "CLAUDE_CODE_CLIENT_KEY": "/path/to/client-key.pem"
  },
  "parentSettingsBehavior": "merge"
}
```

*Must `parentSettingsBehavior` always be added?* Only in a device's first managed settings, which can otherwise replace Claude Desktop's policy, including the sandbox. Existing settings keep that key unchanged.